`invalid_request_error`, with HTTP status 400, is the response type for mistakes on the `fallbacks` field of server-side fallback, the Claude API beta (header `server-side-fallback-2026-07-01`) that retries a refused request on another model. The status and type stay the same whether the beta is missing, an entry names a model that isn't a permitted fallback, two entries resolve to one model, the list exceeds three entries, or an entry sets an unsupported field. The message text tells these cases apart.